GoDaddy's plugin for Claude, as its marketplace listing describes it, can begin from nothing more than a business idea. From that idea a user sees available domains and explores services for getting a small business running. The listing states that no account is required for this. The user builds a cart, and payment then takes place on GoDaddy.com.